"You said the threshold is X; my understanding is Y — can you confirm which goes in the profile? `[premise flagged — verify]`" is model wording for a conflict found during law school clinic setup. It applies when a user's stated deadline, threshold, jurisdiction, case name, registration number, statute number or rule citation disagrees with Claude's understanding or with material the user pasted. The check is meant to happen before the fact enters the configuration, and only for facts Claude can sanity-check. This instruction belongs to the `cold-start-interview` skill of the `legal-clinic` plugin in Anthropic's anthropics/claude-for-legal repository.